Each customer order at an online print shop arrives with its own bundle of images and a layout file. The shop's backend launches a fresh container for every order so an agent can assemble a proof, using self-hosted Claude Managed Agents with one session per order. The developer needs the bundle to be present at startup and the proof to be retrievable at the end.

For a container that you start for each session, the pattern has three steps. Stage the session's files in a directory. Mount that directory as the working directory, which is where the agent keeps its files. Collect the files after the container exits.

In the shop's case, the backend gathers one order's images and layout into a directory, mounts it when starting the container, and picks up the proof once the container has exited. No API serves the working directory.